# Five mistaken beliefs about Claude API OpenTelemetry export

The Claude API sends OpenTelemetry spans to *destinations*, each of which names an OTLP endpoint and the way to authenticate with it. These five assumptions about destinations are wrong.

**"Counting received spans gives an exact count of requests."** A destination can get one span more than once, so duplicates must be removed by trace ID and span ID. A span can also be lost before delivery, and the API has no way to send it again.

**"My endpoint has 10 seconds to answer."** Ten seconds is the ceiling for the whole delivery, including any resend. Within each request, the TLS handshake must finish in 5 seconds, and the response headers must be sent within 5 seconds.

**"The beta header stopped working."** Requests with `anthropic-beta: telemetry-destinations-2026-08-11` still succeed, including those from SDK and CLI versions released during the beta. Their responses use the beta's field names. Migrating means removing the header and reading the new names, for example `delivery_health.traces.last_error` in place of `delivery_health.last_error`.

**"Staying on the `beta` methods preserves the old response shape after an upgrade."** Upgraded versions of the Anthropic SDK and the CLI keep those methods but send no beta header from them. They return only the new names. The migration path is to upgrade and move the calls out of `beta`.

**"Pointing a destination at another host only takes a URL edit."** A new host in the **OTLP endpoint URL** means entering the header values again. If the destination has a **Traces endpoint URL**, that URL needs the same new host, or it must be cleared.